TextToQuant, the backtesting plugin listed in the Claude marketplace, shows where a trading strategy's edge lives by breaking its performance down in two ways: by market regime and by indicator context. Beyond that breakdown, TextToQuant can place strategy variants side by side for comparison, and it can build multi-asset portfolios that run on shared capital.